`zoom-meeting-sdk-android`, a skill in the partner-built Zoom plugin for Claude in `anthropics/knowledge-work-plugins`, tells Claude where to go when an Android Zoom Meeting SDK integration has a signature or JWT mistake. Claude is to chain with two other files in the plugin. One is the OAuth skill, referenced as `../../oauth/SKILL.md`, and the other is the Meeting SDK signature playbook, referenced as `../references/signature-playbook.md`. Both paths are written relative to the Android skill's own folder.